**How to add Previous and Next buttons to a Managed Agents session list**

A dashboard that shows Claude Managed Agents sessions (beta) can offer navigation in both directions, because `GET /v1/sessions` is currently the only Managed Agents list endpoint that supports backward pagination. It does so with cursors, the opaque position markers returned in each response.

1. Request the first page with a page size:

```
GET /v1/sessions?limit=20
anthropic-beta: managed-agents-2026-04-01
```

Send the `anthropic-version` header and your API key as well.

2. Read two fields from the response. `next_page` is the cursor for the following page, and `prev_page` is the cursor for the one before.

3. Set the button states. Disable Next when `next_page` is `null`, since that means no results remain. Disable Previous when `prev_page` is `null`, which is its value on the first page.

4. On a click, send the chosen cursor as the `page` query parameter. The same parameter serves both directions:

```
GET /v1/sessions?limit=20&page=<prev_page value>
```

Handle the backward step in your own code. The auto-paginating iterators in the Anthropic SDKs follow `next_page` and move forward only, so going back always means reading `prev_page` from the response and supplying it as `page` yourself.

Take care before reusing this component for another list. On endpoints without backward pagination, `prev_page` is not `null`: the field is missing from the response entirely. Code that assumes the key exists will need a presence check, and the Previous button should be hidden for those lists.